Catching an older Access Transparency event that disappeared from the Compliance API Activity Feed, or was rewritten there, takes a comparison you make yourself. Retain your exported events, pull the same range from the feed again later, and check the two against each other. You can additionally pass the fresh export to `axt-verify events FILE` to verify it against Anthropic's transparency log (beta). Scheduled verification will not do this for you, since `axt-verify run` re-checks just the events in its 7-day window.